Sentry's `httpx` integration, `vcrpy`, `pytest-httpx`, `respx` and OpenTelemetry's `HTTPXClientInstrumentor` work by patching the `httpx` module. `anthropic` Python SDK 1.x sends its requests through `httpx2`, a fork of `httpx`, so these tools still import without complaint but silently stop seeing Claude API calls. Nothing fails loudly. An application restores coverage with `httpx2.alias_httpx()`, which makes `httpx` resolve to `httpx2` and must run before those tools, or `httpx` itself, are imported.

```python
import httpx2

httpx2.alias_httpx()  # before the tools above or httpx load
```